An enablement lead has a Claude Cowork plugin, a bundle of skills, that turns rough notes into weekly updates. Nearly everyone at her company writes those updates, but she knows most people won't go browsing for a new tool. She also doesn't want to force it on the few who have their own system.

When she publishes it to the organization's private marketplace, the admin-managed catalog of company-approved plugins, she can choose **Installed by default**. With this option the plugin is already installed for everyone, so nobody has to find it and add it. People can turn it off, which covers the colleagues who prefer their own approach. That off switch is the difference from the Required option, where a plugin is installed and stays on. Teammates still can't edit the plugin; updates come from whoever maintains it.